Cutting off every connection between your app and one customer's user profile is possible through the Claude API itself. The result matches what a revocation request to `auth.claude.com` with `user_profile_id` would end. You identify your app by its client ID in `oauth_app_id`, and you get back `revoked_connection_ids`, an empty list when no connection was active. In Linked billing, a Claude Platform OAuth beta feature, this is the unlink endpoint: `POST /v1/user_profiles/{id}/unlink` at `api.anthropic.com`.